**Am I right that crm-autopilot can't delete anything from my Salesforce org?**

That's right. The `crm-autopilot` skill in Anthropic's small-business plugin reaches Salesforce through the Headless 360 server, which the owner adds as a custom connector, and no delete operation exists on that path. The server exposes four tools: `discover` finds operations, `describe` shows an operation's parameters, `dispatch_readonly` handles reads, and `dispatch` carries out the one write the owner approved. None of them offers a way to remove a record.

The skill's reference file, `salesforce-fields.md`, lists deletion among the things the Salesforce path cannot do, and it adds that the skill had no use for it: "No operation exists; the skill never wanted one."